**`$N` after capitals in Claude Code skills and commands**

A `$N` such as `$1` is treated differently in Claude Code skills and commands since version 2.1.347 when it is written after one or two capital letters. In that position it stays as written. The first line below is such a case, and the second line is the form that Anthropic says to use instead.

```
ID$1
$ARGUMENTS[1]
```